**Q: Our help articles are spread across a couple of wikis. What does Anthropic's Customer Support plugin offer on the documentation side, and what else could I plug in there?**

The relevant connector category is "knowledge base," which the Customer Support plugin's files write as `~~knowledge base`, a placeholder for whichever tool of that kind the user connects. Two servers are included for it: Guru and Notion. Confluence and Help Scout are listed as the other options. All four names appear in the knowledge base row of the plugin's `CONNECTORS.md`, in the anthropics/knowledge-work-plugins repository on GitHub. The same file states that plugins are tool-agnostic and that any MCP server in a category works, so the choice isn't limited to Guru and Notion.